`anthropic._types.AsyncTransport` and `anthropic.Transport` were re-exported transport types in the 0.x `anthropic` Python SDK, and version 1.x removed both. Their replacements live in `httpx2`, the maintained fork of `httpx` on which 1.x is built: `httpx2.AsyncBaseTransport` for the async type and `httpx2.BaseTransport` for the sync one.

```python
# 0.x
from anthropic import Transport
from anthropic._types import AsyncTransport

# 1.x
from httpx2 import BaseTransport, AsyncBaseTransport
```